# Worked example: a second sign-in with Entra ID in Claude Code

Priya's organization manages Claude Code from the Enterprise Admin Console and uses in-app Entra ID sign-in with the `device-code` flow. That sign-in needs the `claude` command at 2.1.345 or later, so she updates first.

**First sign-in.** She runs `claude auth login` and selects her organization in the browser.

**Second sign-in.** A further step applies when Claude Code uses in-app Google, Workforce Identity, or Entra ID sign-in, or when a gateway or Amazon Bedrock proxy has its own sign-in. Priya starts `claude` and runs `/login`. With a gateway or Amazon Bedrock proxy that has its own sign-in, Claude Code refuses each prompt and says what to do until this step is done.

Because the Entra ID flow is `device-code` (an empty flow works the same way), Claude Code gives her a code, which she enters on Microsoft's page in her browser. Claude Code then asks for confirmation. It shows her own account, so she selects "Yes, continue". With no account shown, that answer is right only if she entered the code herself. Every other case calls for "No, cancel".

**Her colleague in VS Code.** Tomás runs a terminal command in place of `/login`, as VS Code users do when the sign-in goes through the identity provider, Google, or Microsoft Entra ID:

```text
claude auth login --organization-gateway
```

Here, typing y and pressing Enter stands for "Yes, continue", and Enter alone stands for "No, cancel". With an Amazon Bedrock proxy, he would then start the conversation again.

**Renewal.** The organization sign-in lasts up to about a month. When Claude Code says that it has ended, both run `claude auth login` again and repeat their second sign-in.